Who hands out the credential? That question stalled a Go developer wiring Claude into a ski resort's lift-status chatbot. Her servers run SPIRE Agent, and she expected to request a permanent identity for them from Anthropic.

With Workload Identity Federation (WIF) for the Claude API, the identity token comes from the identity provider you already operate, and it is short-lived. Here that provider is SPIRE, which issues a signed JWT called a JWT-SVID on demand. The workload presents it to Anthropic's token-exchange endpoint, and a successful exchange returns an `access_token` starting with `sk-ant-oat01-`.

After registering a federation issuer and rule, she gives the Anthropic Go SDK a function that fetches the token through the go-spiffe Workload API client:

```go
const audience = "https://api.anthropic.com"

ctx := context.Background()
source, err := workloadapi.NewJWTSource(ctx)
if err != nil {
	panic(err)
}
defer source.Close()

fetchJWTSVID := func(ctx context.Context) (string, error) {
	svid, err := source.FetchJWTSVID(ctx, jwtsvid.Params{Audience: audience})
	if err != nil {
		return "", err
	}
	return svid.Marshal(), nil
}

client := anthropic.NewClient(
	option.WithFederationTokenProvider(fetchJWTSVID, option.FederationOptions{
		FederationRuleID: os.Getenv("ANTHROPIC_FEDERATION_RULE_ID"),
		OrganizationID:   os.Getenv("ANTHROPIC_ORGANIZATION_ID"),
		ServiceAccountID: os.Getenv("ANTHROPIC_SERVICE_ACCOUNT_ID"),
		WorkspaceID:      os.Getenv("ANTHROPIC_WORKSPACE_ID"),
	}),
)
```